The top-level `effort` value of a Claude Sonnet 5.5 request interacts with prompt caching: changing it between requests invalidates the prompt cache. Per-message effort, which is in beta, is the alternative for switching levels partway through a conversation, and it keeps the cache. It requires adaptive thinking. With `between_tools`, the thinking setting that runs the model without up-front thinking, a per-message effort change returns a 400 error.